**Having an MCP server push events to a client**

A client that wants a Model Context Protocol server to deliver events as they occur, without polling, sends one long-lived request per subscription. How it travels depends on the transport: over Streamable HTTP it is a POST to the MCP endpoint, and over stdio it goes to the server's stdin. SEP-3415, the Final-status Events extension proposal created 2026-10-05, calls this method `events/stream`. The request below watches `email.received` and proposes a 15000 ms heartbeat through the optional `heartbeatMs` field.

```json
{"jsonrpc":"2.0","method":"events/stream","id":1,"params":{"name":"email.received","arguments":{"from":"*@anthropic.com","redact_pii":true},"cursor":null,"maxAgeMs":300000,"heartbeatMs":15000}}
```